A postdoc in neuroscience, Tomasz, keeps a spreadsheet where he pastes abstracts and marks each one "yes," "no" or "maybe." He has spent most of a week on it and has not written a line of his review. His problem is common: a thorough literature review means going through hundreds of papers to find the dozen that matter.

Claude speeds up exactly this stage. With PubMed connected, Claude systematically searches the database, evaluates how relevant each paper is to the specific research questions Tomasz gives it, and organizes what it finds. Because relevance is judged against his own questions, he should spell them out in his prompt. Handing over the mechanical sorting leaves his time for synthesis and original analysis, which are the parts of the review that need his judgment.